# Troubleshooting: an automatic spend limit raise looks expired but still applies

**Applies to:** the Claude API's List Effective Spend Limits endpoint, `GET /v1/organizations/spend_limits/effective` (beta organization API), which supports Claude Enterprise organizations only.

**Symptom.** A member's row shows an `auto_raise` object whose `expires_at` has already passed, yet `amount` still shows the raised figure.

**Cause.** This is expected. An automatic raise is a limit set by the automatic approval of a spend-limit increase request. Its `expires_at` is an RFC 3339 datetime marking the start of the limit's next period. Reaching that moment does not by itself change the amount: the limit stays raised until Anthropic reverts it some time later. A past timestamp is therefore valid, and `amount` remains the effective limit to report.

**Finding what comes next.** Read `auto_raise.reverts_to`, which has two variants:

- If the member held a per-user limit before the raise, the revert restores that earlier amount.
- If the member had no per-user limit for the period, the variant's `type` is `inherited`. The revert removes the limit, and any inherited limit applies again.

**Tracing the raise.** `auto_raise.spend_limit_increase_request_id` holds the tagged ID (`slir_...`) of the increase request whose automatic approval set the limit.

**Related symptom: `auto_raise` is null.** The field describes the limit that the row's `spend_limit_id` identifies. It has a value only under two conditions together: the row's `source`, meaning the scope the limit was inherited from, has the type `user`, and that per-user limit has an automatic raise. A member whose limit comes from any other scope always shows `null` here.